**Form transcription with Claude**

Form transcription means reading a document that combines typed and handwritten text, a mix that is common in insurance and report forms. Claude can do this from an image. In the Claude Cookbook transcription recipe (`claude-opus-5-5`, Anthropic Python SDK), a vehicle incident report form was sent with the prompt "Transcribe this form exactly." The reply reproduced headings such as "PERSON INVOLVED" and "WITNESSES", the filled-in values, checked boxes as ■, unchecked boxes as □, and underscores for the lines left blank.